Once a quarter, a city parks department's tool sorts thousands of visitor survey comments by theme using the Claude API. The results land in a dashboard that staff open some days later. A new developer sees the long run time and starts listing speedups: streaming, fast mode, more concurrency.

The question to ask first is who is waiting, and here nobody is. Latency optimization is the wrong approach for such a workload. Cost optimization fits, and Batch Processing is the feature to look at. Streaming isn't worth raising for a caller nobody watches, and fast mode costs more for speed that no one would notice.

If the same codebase also has an interactive path, such as a chat where staff ask about individual comments, that traffic is profiled and reported separately, because one blended number misleads.